Claude Fable 5.2's tool-calling stretches can be quiet ones. In a long turn the model may issue many tool calls one after another and produce little text meant for the user. It might also make the very first tool call without stating what it's about to do. Neither behavior needs a code change to appear, so it is worth checking how a prompt carried over from an earlier model handles keeping users informed.